An engineer on a job-description generator wants two automatic emails for recruiting firms that pay for their own Claude usage: one asking them to add funds and one asking them to raise a limit. He looks for a field in the failed response that picks the right email.

The response can't make that choice. Under Linked billing, a beta feature of Claude Platform OAuth, the Claude API can refuse a request with a 402 when nothing on the billed organization's account can pay for it. The case is documented under `linked_organization_spend_limit_reached`, and the response doesn't say whether a lack of credit or a spend limit caused the refusal.

One email should cover both: check the credit, the spend cap set for the app, and the organization's monthly spend limit. He can also resend a refused request as one that his company pays for.